**Can I pin the built-in Excel skill in Claude Managed Agents, or do Anthropic's skills always run the newest release?**

You can pin it. In the `skills` array of a Managed Agents (beta) agent definition, `version` accepts either `"latest"` or a specific version number, and that holds for Anthropic's pre-built skills as much as for custom skills created through the Skills API. The field is optional on both kinds. Leaving it out selects `"latest"`, so these two references are equivalent:

```json
{"type": "anthropic", "skill_id": "xlsx"}
{"type": "anthropic", "skill_id": "xlsx", "version": "latest"}
```

To hold the `xlsx` skill at one version, replace `"latest"` with the specific version number you want.